`claude-code/testing` is the module a Claude Code mod test imports its tools from:

```ts
import { describe, expect, mock, test, tier } from 'claude-code/testing'
```

A test receives the engine's own `$` and a plugin's `on`. Every call on `$` is one the engine makes, passing through every hook of the mod loaded as it ships. Hooks registered with `on` sit beneath the mod, where the rest of the world would be, with nothing beneath them. A call they leave unanswered throws and names its event. `ui.render` does answer, with the node Claude Code draws.